Writing outbound copy that fits each prospect's industry, role and interests was the job of one component in Apollo's sales engagement platform. A user clicked to create a message, and the text was drafted for that prospect, whether it was a personalized email or part of a follow-up sequence. Anthropic's customer story calls this component the AI Copywriter model and states that every AI-driven outbound message came from Claude 3.5 Haiku.